Farid's MCP server for a video studio has two unusual tools. One comes with its own user interface for picking a clip, and another starts a render that runs for a long time. He wants to see the picker drawn on screen and to follow the render's progress as a tool call.

The MCP Inspector web client has a tab for each. **Apps** appears when the server exposes MCP App tools, and it renders a tool's UI in a sandboxed frame. **Tasks** tracks long-running tool calls. Its condition depends on the protocol era, legacy or modern: in the legacy era the server needs `capabilities.tasks`, and in the modern era it needs the tasks extension. If Tasks is absent, Farid should check the condition that matches his era.